Someone who wants several MakeBox plugins for GoHighLevel might ask how many plans that takes. The stated answer is one: a single MakeBox plan includes every MakeBox tool for GoHighLevel and every MakeBox plugin for it. That claim appears in the Claude marketplace listing of Appointment Booking for GoHighLevel, the plugin for viewing, booking, moving and cancelling appointments.